**When I fetch a connector through the Claude API, what kind of object do I actually get back?**

Get Connector (`GET /v1/organizations/connectors/{connector_id}`) returns a `BetaConnector` object. It represents a remote MCP server that the organization has added, and you can recognize it in the JSON by its type:

```json
"type": "connector"
```

The same object carries details such as the connector's `id`, `name`, `url` and `tool_policies`. You get one only for a connector the organization still has, since a removed one returns `404`. The endpoint is part of the Connectors API, a beta for Claude Enterprise organizations that requires the header `anthropic-beta: ce-connectors-2026-09-16`.